**Can I stack `fallbacks` with batches or the SDK's retry middleware?**

*Belt and suspenders: I'd like to leave our client-side fallback middleware on and add the `fallbacks` field too. We also run nightly batch jobs where it would be handy.*

Neither combination is allowed. The `fallbacks` field turns on server-side fallback, a beta feature where the Claude Messages API retries a refused request on another model. A request that carries this field can't also use any of these three:

- batch processing
- a fallback credit token
- the client-side fallback middleware

For a given request, pick one side to do the retrying. Server-side fallback returns the answer from one API call, while client-side fallback has the SDK retry. Your nightly batch requests need to go out without `fallbacks`.